`client.beta.environments.work.worker(workdir="/workspace").handle_item()` runs a single claimed work item in a Python webhook handler for self-hosted Claude Managed Agents workers (beta). It takes five arguments: the work ID, the environment ID, the session ID, the environment key and the work secret. The `work` object is an item yielded by `client.beta.environments.work.poller()`. Its `work.id` identifies the item, while `work.data.id` supplies the session ID.

```python
await client.beta.environments.work.worker(workdir="/workspace").handle_item(
    work_id=work.id,
    environment_id=environment_id,
    session_id=work.data.id,
    environment_key=environment_key,
    work_secret=work.secret,
)
```